**I was hoping to count Claude Code's `[claude-code:unrecognized_model]` lines to see how many requests hit my proxy model. A long run produced only two lines, though. Are some getting dropped?**

Nothing is being dropped; the line isn't written per request. Claude Code writes it once per model ID per process, so repeated requests to the same unrecognized ID in one process produce a single line.

Two lines from one process mean two different unrecognized IDs. Each further ID that Claude Code doesn't recognize gets its own line, such as an ID that a subagent or background functionality uses. Read the JSON after the prefix to tell them apart: `model` gives the configured string, and a `query_source` value starting with `agent:` points to a subagent.